Priya leads platform engineering at a logistics company. Her team already describes its infrastructure in Terraform files, and she wants to know whether the things they set up for Claude can be written down the same way instead of being kept apart from everything else.

Anthropic's Claude changelog answered this on Dec 3, 2026. The entry announced that the Anthropic Terraform provider was available in beta, so users can manage Claude Platform resources as code. The provider lets Priya's team define those resources in code alongside the rest of their infrastructure. To start, she installs it from the Terraform Registry with `source = "anthropics/anthropic"`. Since the release is a beta, she should expect that resource types and arguments can change while it lasts.